**`gke.sandboxAPIVersion`**

`gke.sandboxAPIVersion` is a GKE-only setting of the `cma-sandboxes` Helm chart that lets an operator of Claude Managed Agents sandboxes choose when a release moves to the `v1beta1` Agent Sandbox API. Without it, the chart takes `v1beta1` at a `helm install` or `helm upgrade` on a cluster that serves it, and the dispatcher takes it when it starts. Set the value to `v1alpha1` and run `helm upgrade` before the cluster serves both versions. Remove the setting in the first migration step, which deletes the warm pool, upgrades the release and restarts the dispatcher.

```yaml
gke:
  sandboxAPIVersion: v1alpha1
```